Tapping the send arrow empties the text box in a Python-backed dream-journal app. Now and then an entry vanishes: `claude-haiku-4-5-20251001` never refers to it again, and it's missing from the saved history.

The backend uses the SDK thread helper for message threads, a beta feature that keeps the conversation on the server. The helper lets go of the messages given to a call in two cases. One is a call that fails before a response starts, for example with an API error. The other is a response with `stop_reason: "refusal"`, where the helper returns the response as usual but takes back that call's messages.

The app should therefore hold its own copy of the entry until the outcome is known. After a failed call, it passes the same messages to `send()` again. After a refusal, it should send a rephrased message, and the helper's next turn starts a new thread.